**Q: Code tab session is deleted, but its worktree folder is still on disk. Bug?**

It's a known possibility. Claude Desktop can leave a deleted Code tab session's worktree behind. This can happen, for example, when the worktree has uncommitted changes, when it's locked, or when it can't be removed. Anyone clearing session data from a developer's computer should look in the worktree folders directly instead of assuming they disappeared with the session. Worktrees are usually in `<project-root>/.claude/worktrees/`, or in whichever folder is set in the **Worktree location** setting. Securing and deleting this local data is the organization's responsibility.